A podcast analytics service has two job queues for the Claude API. One handles single-episode transcripts. The other handles huge full-season transcripts that use the 1M token context window, and it has its own throttle, tuned long ago to a separate set of limits for such requests.

That second throttle tracks limits that no longer exist. On March 13, 2026, Anthropic removed the dedicated 1M rate limits for all models that support the 1M token context window. An account's standard rate limits, the caps on how much traffic it can send, now apply across every context length. A short episode request and a season-long request fall under the same standard limits. The developer can delete the special long-context numbers and pace both queues against the account's standard limits.